**Keeping context lean for long-running agents**

For agents that run over long periods, Anthropic promised to teach developers how to "keep context lean," and it pointed to a trio of Claude Platform capabilities for the job. Compaction was one of them, alongside tool search and programmatic tool calling. These three were presented together for that purpose in the Code with Claude session called "Getting more out of the Claude Platform."